**Tampered signature: a 400 that no binding setting changes**

A tampered signature on a resent `thinking` block produces a Claude API 400 containing ``Invalid `signature` in `thinking` block`` and lacking the sentence "The block is bound to a different conversation." That absence separates it from the history-editing error, which opens with the same clause but is caused by a changed system prompt, tool list or earlier message. The tampered case is a 400 unconditionally. No value of `thinking.block_binding.prefix_mismatch_behavior` (beta `thinking-binding-controls-2026-08-01`) avoids it, `"drop_block"` included.